**Q: Our company starts Claude Code through its own launcher. How do we get the processes that Claude Code starts for itself in the background to go through it as well?**

Use `CLAUDE_CODE_PROCESS_WRAPPER`, which Claude Code 2.1.208 added for this situation. With it, agent view and the background service honor a corporate launcher. They do so by running every Claude Code self-spawn, meaning each time Claude Code starts another process of itself, through a required wrapper executable. The changelog names those two parts of Claude Code, agent view and the background service, as the ones that follow the wrapper. You need version 2.1.208 or later for `CLAUDE_CODE_PROCESS_WRAPPER` to be available.